**Opening a spreadsheet in Claude without dragging it in**

Marisol does the books for a small landscaping firm. Several times a day she finds an invoice PDF or a budget spreadsheet in a folder, switches to Claude Desktop, and hunts for the same file again from inside the app. She wants to start from the file itself.

The operating system's "Open with" menu covers this. Claude Desktop v1.44121.1 (2026-09-02) added Claude to that menu for common work files, including spreadsheets, PDFs, Word and PowerPoint documents, text files, and images. Marisol opens the file's "Open with" menu and picks Claude.

The entry was added on macOS and on Windows. On Windows it applies to Microsoft Store and MSIX installs, so if her office PC runs Windows, the way Claude Desktop was installed there matters.